# Decision Guide: Template, Length and Voice in proposal-builder

The proposal-builder skill, part of Anthropic's Small Business plugin in the anthropics/knowledge-work-plugins repository, gives Claude a rule for each of four choices that depend on the owner and the customer.

**Does the owner already have a proposal template?**
- If so, Claude uses it.
- If not, Claude falls back on the layout in the skill's reference file `proposal_structure.md`.

**Who is the proposal for?**
- For most small-business proposals, the target is two to four pages.
- A repeat customer buying routine work can get one page. The skill says not to make a customer who has bought the work six times read a full proposal.
- A response to an RFP (request for proposal) runs as long as the RFP requires. Compliance beats brevity in that case, and page limits are usually mandated anyway.

**Is there a voice profile for the owner?**
- When the owner's shared voice profile exists, the proposal's tone matches it.
- When no profile exists yet, Claude asks for three emails that the owner was happy with.
- When the owner declines, Claude writes in a plain and neutral tone and tells the owner that the proposal is un-voiced. It never invents a personality.

**Should the layout be kept?**
Two conditions must hold: the owner had no template, and the proposal came out well. Claude then makes this offer, once:

```
Want me to save this layout as your standard proposal template? Next one would
start from it instead of from scratch.
```

If the owner says yes, Claude stores the layout so that later proposals match it.